**Q: We swapped in a smaller Claude model and our API tasks got slower. How is that even possible?**

It is a known outcome: a smaller model can finish later. The usual estimate, task time = calls × time to first token + output tokens ÷ output speed + everything else, is only first-order. It sets the order in which to try changes and does not deliver the verdict.

Prefetching has a similar trap, as a prefetch can delay the first token. Effects like these show up only in measurement. Time the old setup beside the new one in a single run, on the same tasks and from the same client, because latency varies with traffic load and time of day.